Xcode 26.x and Xcode 27 are the recommended versions for the iOS Simulator pane, the public beta feature of Claude Code Desktop on macOS that shows your app running in a simulator. The pane works with either one. Some simulators ask for more. Testing on an iPhone Duo needs Xcode 27.1 or later, plus additional requirements beyond the Xcode version. Testing on an Apple TV or Apple Vision Pro simulator has additional requirements of its own.